A newsroom script submits archived articles to Claude for bulk summarizing, pauses for a fixed ten minutes, then tries to read the output. Some nights the work isn't finished when the pause runs out. The editor's tooling needs to continue only once the job is really done.

With the Message Batches API, Claude's asynchronous route for Messages API requests, the approach is polling: fetch the batch repeatedly and check its status. In the Python SDK, where `message_batch` is the object returned by `client.messages.batches.create`:

```python
import time

while True:
    batch = client.messages.batches.retrieve(message_batch.id)
    if batch.processing_status == "ended":
        break
    time.sleep(60)
```

The loop exits when `processing_status` equals `"ended"` and otherwise sleeps 60 seconds before asking again. Most batches complete within 1 hour and the maximum is 24 hours, so a fixed ten-minute wait is unreliable.